`items.group` describes the rate-limit group of an entry in the `anthropic_rate_limits` data source of the Anthropic Terraform provider (public beta). It has one nested attribute for each group type, and each of them has an `id`. `batch` stands for the Message Batches API, `files` for the Files API, `model_group` for a family of models, `skills` for the Skills API, `token_count` for the Token Count API and `web_search` for the Messages API web search tool.

```hcl
data "anthropic_rate_limits" "counting" {
  group_type = "token_count"
}

output "token_count_group_id" {
  value = data.anthropic_rate_limits.counting.items[0].group.token_count.id
}
```